# Design note: a "storage and keys" panel built on the Claude Compliance API

This internal dashboard panel reads `GET /v1/compliance/activities` and groups organization activities into four rows.

**External Storage.** External Storage is a storage bucket that the organization owns and registers. Registration produces `org_external_storage_created`. The panel does not label the storage active at that point, because activation is a later step: `org_external_storage_activated` is recorded when the organization activates the storage after it passed verification. `org_external_storage_deleted` marks deletion.

The panel gives draining its own state. `org_external_storage_draining` is recorded when a workspace update or archive detaches the storage and leaves no workspace using it. Once that detach takes effect, the bucket receives no new data. Data already in the bucket is kept until it expires, so the label must not suggest that the bucket is empty.

**Keys.** CMEK (customer-managed encryption key) external key configs have four types: `org_external_key_created`, `org_external_key_updated`, `org_external_key_deleted` and `org_external_key_validated`. The last one means that the config was validated against the customer's KMS (key management service), which the panel shows apart from creation.

**Exports.** An organization data export appears as `org_data_export_started` and `org_data_export_completed`. A third type, `org_data_export_accessed`, records that the export file was accessed or downloaded through a signed URL. The panel therefore separates "export finished" from "file retrieved".

**Residency.** `org_data_residency_updated` records an update to the organization's inference data residency settings. It concerns inference, so the panel keeps it out of the External Storage row.